**Questions about the Data Note in a pre-meeting prep doc**

*What is the Data Note?*
It is the provenance section of the client prep doc produced by the pre-meeting skill of Anthropic's Claude for Financial Advisors plugin. Together with the Executive Summary it forms the pair of unnumbered sections at the top of the doc. The drift analysis of the plugin's /portfolio-rebalance-review skill begins with those same two sections.

*Where does the doc's layout come from?*
The skeleton is `templates/pre-meeting-template.md`, kept in the skill's folder. The skill directs Claude to read it before writing and to leave its section headings and line labels as written.

*What does the Data Note always cover?*
It gives the sources and their as-of dates, the total on which figures are computed, and the positions left out of that total. It also names the household's reference once, in the form reused by every figure that carries one, including those in the Executive Summary.

*Which parts are conditional?*
The saved portfolio that the analytics ran on is named when they ran, and nothing is said about them when they didn't. The research read's Sources lines follow the same pattern. A fee-basis line is added only when a read carrying the analytics platform's own advisory-fee assumption is included.

*How does research output reach the Data Note?*
A research read, which covers an asset manager's published research, returns Entries and Sources. The Sources lines are copied as written, one per piece, under the **Sources and as-of** line. The entries go to the doc's research block instead, and the read's `notes` are for Claude and appear nowhere in the doc.